**Q: I'm new to the Claude Files API. Can uploads expire automatically, and can I list just a few specific files?**

Both are supported in the current response format, which you get on the Claude API by sending `/v1/files` requests without the `files-api-2025-04-14` beta header. The Files API has been out of beta since August 19, 2026.

For expiration, set `expires_in_seconds` when you upload a file. File objects report the expiration in `expires_at`.

For listing, the `ids[]` filter narrows the results to particular files. Longer lists are paginated with `page` and `next_page`.

If you copied sample code and don't see these fields, check whether it still sends the beta header. Requests to `/v1/files` that include `files-api-2025-04-14` keep working, but they return the previous response format.